Mei, an organization administrator, wants Anthropic to trust tokens issued by GitHub Actions. She sees a variable called `ANTHROPIC_API_KEY` in a sample command and is about to fill it with her Admin API key.

That key would not work. The command calls Create Federation Issuer, a beta Claude API endpoint that registers an OIDC issuer for workload identity federation:

```bash
curl https://api.anthropic.com/v1/organizations/federation_issuers \
    -H 'Content-Type: application/json' \
    -H 'anthropic-version: 2026-10-21' \
    -H "Authorization: Bearer $ANTHROPIC_API_KEY" \
    -d '{
          "issuer_url": "https://token.actions.githubusercontent.com",
          "name": "github-actions"
        }'
```

Whatever the variable is called, the bearer value must be an OAuth access token carrying the `org:admin` scope, since Admin API keys are not accepted here. Mei can obtain such a token with `ant auth login --scope org:admin`, or from a workload identity federation rule, and place it in that variable before running the command.